# Code review: a Managed Agents launcher that misses events

This TypeScript function, written with the beta Claude Managed Agents API in `@anthropic-ai/sdk`, starts a repository review. Its author reported that early events never arrived.

```typescript
const session = await client.beta.sessions.create({
  agent: { type: "agent", id: agent.id, version: agent.version },
  environment_id: environment.id,
  async_tools: { type: "enabled" },
  title: "Code review session",
  resources: [
    {
      type: "github_repository",
      url: "https://github.com/owner/repo",
      mount_path: "/workspace/repo",
      authorization_token: process.env.GITHUB_TOKEN,
      checkout: { type: "branch", name: "main" },
    },
  ],
});

await client.beta.sessions.events.send(session.id, {
  events: [{ type: "user.message", content: [{ type: "text", text: "Review the auth module" }] }],
});
const stream = await client.beta.sessions.events.stream(session.id);
```

**Approved: session creation.** The call references an existing agent by ID and version, points at an environment, enables `async_tools`, and names the run through `title`. Inputs belong in `resources`, and the repository entry is well formed. It mounts the `main` branch at `/workspace/repo` and reads its token from `GITHUB_TOKEN`.

**Approved: message shape.** A `user.message` sits in the `events` array and carries its text in a content block.

**Change requested: ordering.** The stream is opened after the send. A session's event stream delivers only what happens once it is open, so anything emitted between those two calls never reaches this stream. Swap them to follow the stream-first pattern:

```typescript
const stream = await client.beta.sessions.events.stream(session.id);
await client.beta.sessions.events.send(session.id, {
  events: [{ type: "user.message", content: [{ type: "text", text: "Review the auth module" }] }],
});
```